For a Claude Managed Agents agent (beta) to call tools on a Model Context Protocol (MCP) server that your self-hosted worker connects to, each tool the server lists must be declared on the agent. The translation is field for field: `name` stays `name`, `description` stays `description`, and `inputSchema` becomes `input_schema`. The Python below, where `listed` is the result of `list_tools()` and `Any` and `cast` come from `typing`, falls back to the tool's name when it has no description. Every resulting entry has the type `custom`.

```python
custom_tools = [
    {
        "type": "custom",
        "name": tool.name,
        "description": tool.description or tool.name,
        "input_schema": cast(Any, tool.inputSchema),
    }
    for tool in listed.tools
]
```